One working-folder approval stop disappeared from Claude Code on September 11, 2026. When the place being saved to was the session scratchpad, a certain kind of read could go ahead in version 2.1.269 without pausing for that approval. The operations covered were artifact database reads, specifically those that save into the scratchpad.